**`SESSION_CUSTOMER_COUNT_LIMIT` and `SESSION_AGENT_COUNT_LIMIT`**

These two Zoom Cobrowse SDK errors report that a co-browsing session has too many participants of one role. `SESSION_CUSTOMER_COUNT_LIMIT`, error 1012, is raised beyond the limit of 1 customer, the person whose browser is shared. `SESSION_AGENT_COUNT_LIMIT`, error 1013, is raised beyond the limit of 5 agents, the people who view the customer's page. Both values come from the session limits table of the `zoom-cobrowse-sdk` skill in the partner-built Zoom plugin for Claude (anthropics/knowledge-work-plugins).